`inferenceProvider` is an enum MDM key that names the inference provider for Claude Desktop, and `inferenceModels` is the model list, an array of strings or objects. `deploymentOrganizationUuid` is a string holding the organization UUID. For gateways, `inferenceGatewayBaseUrl` holds the base URL and `inferenceGatewayApiKey` holds the API key, both as strings. These five keys were in the baseline managed configuration listed under Claude Desktop v1.3036.0 (2026-04-16).